Six percentiles, p1, p5, p25, p75, p95 and p99, help describe a numeric column such as revenue or duration. They are reported together with the minimum, maximum, mean, median (p50) and standard deviation. A count of zeros is included too, as is a count of negative values if negatives are unexpected. This list is what the `/explore-data` skill, in the data plugin of Anthropic's knowledge-work-plugins GitHub repository, prescribes for metric columns.